For estimating both federal and state taxes from within Claude, the Claude marketplace offers a plugin built on Aiwyn's tax engine. That plugin is Aiwyn Tax. Anyone who knew it under its earlier name, Column Tax, is looking at the same listing, since the marketplace page names Column Tax as the former name and Aiwyn Tax as the current one.